**Claude doesn't know anything about our internal processes. Is there a way to fix that?**

*It's great on general questions, but ask it something about how our company does things and it falls short. What's the usual approach?*

The usual approach is Retrieval Augmented Generation, or RAG. Claude handles a wide range of tasks well, but it may struggle with queries that depend on your unique business context. RAG addresses that gap by letting Claude draw on material you already have, such as internal knowledge bases or customer support documents. With access to those sources, Claude becomes significantly better at answering domain-specific questions. Anthropic's Claude Cookbook has a guide, "Retrieval augmented generation," that walks through building such a system.